**Our support agent works alone and only consults an advisor, set up through the old `coordinator` type. When migrating, can I send just the type and the advisor?**

Send two more members, both disabled. A type change in Claude Managed Agents (beta) replaces the whole `multiagent` block, omitted members take their defaults, and `workflows` defaults to enabled. An agent whose only `coordinator` entry was an advisor does its own work without delegating, so `subagents` and `workflows` should be off. In Python, with `advisor_model` holding the advisor's model:

```python
multiagent = {
    "type": "multiagent_20261001",
    "advisor": {"type": "enabled", "model": advisor_model},
    "subagents": {"type": "disabled"},
    "workflows": {"type": "disabled"},
}
```

Pass the block in one `agents.update()`. Sessions that already exist stay on the old block. None of this applies on Amazon Bedrock, which has no advisor models and accepts only `coordinator`.